Text typed after `/claude-api latency-optimize` is the request that this claude-api skill subcommand acts on. It may be a path, a change to try, a target or a question, and the work starts from it without asking again. A latency request made in plain words, without the subcommand, is read the same way. The subcommand concerns time per completed task in Claude API applications. Its goal is a shorter wait the user can trust or a straight answer, not a document about latency.